Stop sequences have a limited effect on JSON produced with Claude structured outputs, the feature that holds output to a JSON schema. A stop sequence cuts the JSON short only where the schema permits that text, for example inside a string value. At any other position, the text counts as output that doesn't match the schema. Because a stop sequence can end the JSON early, parse JSON output only when `stop_reason` is `end_turn`.